Whom to contact depends on where you run Claude. Amazon Bedrock customers go to AWS, while customers of Claude Models on Google Cloud (Google managed) go to their Anthropic account team. These are the respective paths to Enterprise Frontier Safeguards (EFS), a beta offering that gives eligible organizations Zero Data Retention with Claude's most capable models.